**Is there a Claude API call that tells me about my own organization?**

*I'm new to the Claude API and just want to see the org details behind my key. Does an endpoint for that exist?*

Yes. The endpoint is called Get Current Organization, and you reach it with `GET /v1/organizations/me`. It retrieves information about the organization associated with the API key that authenticates the request, so the key you send decides which organization is described. The full URL is `https://api.anthropic.com/v1/organizations/me`. What comes back is an `OrganizationInfo` object containing the organization's `id`, its `name`, and a `type` field that is always `"organization"`.